The `reg-monitor` directory in Anthropic's claude-for-legal repository is the Managed Agent cookbook for `POST /v1/agents`, meaning it holds the template a platform team uses to deploy Reg Monitor as a Claude Managed Agent. It shares its source with three pieces of the regulatory-legal plugin: the `reg-change-monitor` Claude Code agent, the `reg-feed-watcher` skill and the `policy-diff` skill. Reg Monitor checks regulatory feeds, filters items by materiality and writes a digest.